The first provisioning run for an astronomy club's telescope-booking tool cannot save anything to disk. Its maintainer had copied a compose file onto the VM and made the folders as root, and she is tempted to run the containers as root too.

The Docker Compose deployment of MCP tunnels on Claude Platform (research preview) runs its containers as the non-root UID `65532`, and they need write access to `data/`. The folder's ownership is the thing to change. In the programmatic access flow, the deployment directory is prepared like this:

```bash
mkdir -p mcp-tunnel/{config,data}
cd mcp-tunnel
sudo chown 65532:65532 data
```

The `setup` service mounts `./data:/data` and is given `--output=dir:/data`, so that is where it stores the tunnel ID and CA. The `config` folder holds the proxy configuration that she writes herself as `config/mcp-proxy.yaml`.